Kenji is the IT administrator at an architecture firm, where he already looks after Claude's desktop app for staff from one central place. Now the developers want Claude's coding tool, and the finance and proposals teams want Claude in their spreadsheets, slides, documents, and mail. He asks whether he can handle these from the same place.

He can, in beta. Admins who manage Claude Desktop from the Enterprise Admin Console can now also manage Claude Code and Claude for Excel, PowerPoint, Word, and Outlook there. The condition fits Kenji because the Enterprise Admin Console is where he manages Claude Desktop today. Claude Code covers the developers' request, and Claude for Excel, PowerPoint, Word, and Outlook covers the other teams. When he briefs his manager, he notes that managing these products from the console is still a beta capability.